**I'm new to planning trips in Claude and I'm a visual person. If I add Expedia's plugin, can I see where the hotels actually are, and can I line up a few flights against each other?**

You can do both. With the Expedia plugin for Claude, you search for hotels by giving a destination and dates, and you can view the results on a map. For air travel, the plugin lets you compare flight options side by side.

As an example, someone planning a weekend in Chicago could search hotels for those dates, look at their locations on the map, and then compare the flights for the same trip. The plugin's marketplace listing says it is currently available for travelers in the US.